An infrastructure administrator has one launch script on two build machines, and it behaves differently on each. The script passes `--bg` and `-p` to `claude` together. One machine prints a complaint, while the other says nothing and leaves behind a job that nobody can open.

The Claude Code version explains the gap. Version 2.1.198 and later report the combination:

```text
--bg and --print conflict: --print never starts the interactive session that `claude agents` attaches to, so the job would be unattachable. The prompt is the positional — drop --print: `claude --bg '<task>'`.
```

Before v2.1.198, pairing `--bg` with `-p` or `--print` silently created a background job that could never be attached to. The quiet machine is running the same faulty command without the warning, so the script should keep only one of the two flags.